**Decision guide: which Claude Tag event answers your question?**

Claude Tag changes appear as events in the Activity Feed. The Claude Tag API is in beta and limited to Claude Enterprise organizations. Before choosing an event, translate the terms: names say "agent" for a Slack channel or workspace and "proxy profile" for a Claude Tag Bundle. They say "proxy rule" for a domain entry or for the hosts and paths that get a Bundle credential.

| Question | Event |
| --- | --- |
| Was a channel or workspace set up? | `ccr_agent_created` |
| Was it set up and tied to Slack IDs? | `ccr_agent_slack_binding_created` |
| Did one of its settings change? | `ccr_agent_updated` |
| Was it removed? | `ccr_agent_deleted` |
| Was a credential added? | `ccr_agent_proxy_credential_created` |
| Did a credential's name, hosts, or `auth` change? | `ccr_agent_proxy_credential_updated` |
| Was a secret replaced outside the API? | `ccr_agent_proxy_credential_rotated` |
| Was a credential deleted? | `ccr_agent_proxy_credential_deleted` |
| Was a domain entry or credential added? | `ccr_agent_proxy_rule_created` |
| Did a domain entry, or a credential's hosts or paths, change? | `ccr_agent_proxy_rule_updated` |
| Was a domain entry or credential deleted? | `ccr_agent_proxy_rule_deleted` |

The credential and rule families overlap. Adding a credential, deleting it, or changing its hosts records one event from each family, so a tally across both sees two events for one action.

Some changes call for a specific family. Domain entries are followed through rule events. A credential's name and `auth` are listed under `ccr_agent_proxy_credential_updated`, while its paths are listed under `ccr_agent_proxy_rule_updated`. A tool that follows every part of a credential should watch both.